A policy analyst has drafted a briefing with Claude that weighs several competing arguments. No test can be run on it, and the colleague she'd normally ask is away. She wonders whether handing the draft to another AI for review is something people actually do.

It is one of the practices recorded in Anthropic's Education Report "How people check Claude's work." In that study of 129 Claude Academy participants, 10 accounts described using a second AI to check the first AI's work on nuanced knowledge work tasks. The report counts another AI among the external checks participants used, alongside source documents, official docs, their own data, and other people.

The analyst can give her briefing to a second AI for review. The count of 10 describes only this sample, mostly daily users, and is not a prevalence claim.